**Self-hosted sandbox plus MCP tunnel**

A self-hosted sandbox combined with an MCP tunnel is the Claude Managed Agents (beta) setup for keeping both execution and tool access inside your boundary. The sandbox puts the agent's tool execution on your infrastructure, and the tunnel controls how Anthropic reaches MCP servers in your network. The pairing is optional: a self-hosted session can use public MCP servers as well as tunneled ones. If you would rather have no tunnel, wrap the MCP server as custom tools that your worker serves.